**What `billing_group_ignored: true` means**

On a Claude apps gateway `spend.metered` audit event, `billing_group_ignored: true` reports that the request named a group that the identity provider (IdP) didn't send. The group name comes from the developer's `attributionProject` setting in Claude Code. To diagnose it, call the gateway's admin API and compare the setting with the `groups` array returned for that developer:

```
GET /v1/organizations/spend_limits/effective
```

That array holds the developer's last-seen IdP groups. The `attributionProject` value must be spelled as the IdP sends it, letter case included. Spend-by-group logging requires Claude Code v2.1.327 or later on gateway replicas and developer machines.